Someone who wants to produce Google Analytics reports, or change how Google Analytics is configured, while working in Claude can find a plugin for that job in the Claude marketplace. It appears under both the Marketing category and the Websites category. Markifact made it, and it is published under the name Google Analytics by Markifact.